A developer at a veterinary network is putting Claude behind an appointment hotline, and callers hang up when the line stays silent after they speak. The measure that matters here is time to first token (TTFT), how long it takes to see any response from the model.

The Claude Cookbook "Latency Optimization on the Claude API" (November 2, 2026) ranked 32 settings for a phone line product by p90 (90th percentile) TTFT, keeping those that met a 95% quality bar. Its pick was Opus 5.5 at low effort with fast mode, which speeds up output. That setting had a p90 TTFT of 0.65 seconds, 98.8% accuracy and a cost of $0.069 per task.

Those figures came from a synthetic workload on the Messages API with tools that answer instantly, so the developer should test this setting on the hotline's own tasks before shipping it.